The maintainer of a game studio's dialogue-writing agent notices that her database keeps an entry for every model reply, even for conversations she deleted. Nobody on the team uses these entries, and she has been thinking of clearing them by hand.

Self-hosted Claude Managed Agents has a server setting for this. The entries are model reply records, kept 45 days by default so an administrator can trace a reply to its session and people. Setting `store.model_request_retention_days` to `0` stops the records and permanently deletes them from the database, usually within 2 hours of the last restart. She should upgrade every server to the latest release first, since an earlier release fails to start with the setting, then set it and restart.

Two consequences matter. Backups keep their copies, and without the records the server can't find the session behind a reply.